Priya, a wedding photographer, has been working through the Claude Academy course "AI Fluency for creative work" between shoots. She has finished the lesson on Delegation and Diligence and wants to know how much is left before she is tested.

Two lessons remain, both in the section named "Putting it all together". The first is "AI roles as Delegation outcomes". The second shares its title with the section, "Putting it all together", and it is the final lesson before the course quiz. Because section and lesson have the same name, Priya should check that she has taken both lessons in that section. From the last one she proceeds to the 6-minute course quiz, which is followed by the completion badge.